A genealogy site plans free, standard, and premium research helpers. All three must read the same large family-record files, and the developer fears that cheaper models would force smaller uploads.

File size doesn't decide this choice on Claude Platform: Claude Fable 5.2, Claude Opus 5.6, Claude Sonnet 5.6, and Claude Haiku 5.5 all have a 1M-token context window and 128K max output on the synchronous Messages API. Base price is what separates them:

| Model | Input / output per million tokens | 10M in + 1M out |
| :---- | :---- | :---- |
| Claude Fable 5.2 | $8 / $40 | $120 |
| Claude Opus 5.6 | $4 / $20 | $60 |
| Claude Sonnet 5.6 | $2 / $10 | $30 |
| Claude Haiku 5.5 | From $0.10 / $0.50 | From $1.50 |

Claude Fable 5.2, the most expensive, is built for demanding reasoning and multistep deep research. The Claude Haiku 5.5 figures are starting prices.